Eighteen Claude models can set their own reasoning depth request by request. The 4.x models among them are `claude-opus-4-8`, `claude-opus-4-7`, `claude-opus-4-6` and `claude-sonnet-4-6`. The others are `claude-fable-5-2`, `claude-mythos-5-2`, `claude-fable-5-1`, `claude-mythos-5-1`, `claude-fable-5`, `claude-mythos-5`, `claude-mythos-preview`, `claude-opus-5-6`, `claude-opus-5-5`, `claude-opus-5`, `claude-sonnet-5-6`, `claude-sonnet-5-5`, `claude-sonnet-5` and `claude-haiku-5-5`. The capability they share is adaptive thinking, whose status on Claude Platform is stable.